**Why is `Every turn:` highlighted on this plugin?**

The highlight means that the plugin's always-on figure is 2,000 tokens or more. The always-on figure is what the names and descriptions of a plugin's skills, agents and commands add to every Claude Code session where the plugin is enabled, whether or not anything runs.

You see the line in the **Context cost** section of the details pane, which appears in `/plugin` when you browse a marketplace's plugin list and select a plugin. The section also has a `When invoked:` line, but the 2,000-token highlight applies to `Every turn:`. Claude Code shows this section for plugins in the official marketplace, and a plugin in your own marketplace doesn't have it.